If an admin switches off pre-approval of an app for the users under a Zoom account, OAuth requests can fail with "The token is disabled by admin." A separate message, "The app has been disabled", appears when the app itself is disabled, and Zoom support has to be asked to enable it. For the admin case too, the Zoom plugin's `oauth-errors.md` file recommends contacting Zoom. The disabled token is error 4738, and the disabled app is error 4717.